The competitive-brief skill in Anthropic's Marketing plugin directs Claude to research every competitor by web search in five areas. Claude looks at the company website (homepage messaging, product pages, about page, pricing page), at recent news from the last 6 months (press releases, funding announcements, product launches, partnerships), at content strategy, and at review sites and third-party comparisons. The fifth area, job postings, is marked optional.